**Where do annotations go on an MCP embedded resource?**

*I nested `annotations` inside the `resource` object of my embedded source file, since they describe the file. A colleague says that's wrong. Who's right?*

Your colleague. In the Model Context Protocol 2026-07-28 schema, `annotations` is a field of `EmbeddedResource` itself, a sibling of `resource`. The inner object for a text file carries `uri`, `mimeType` and `text`:

```json
{
  "type": "resource",
  "resource": {
    "uri": "file:///project/src/main.rs",
    "mimeType": "text/x-rust",
    "text": "fn main() {\n    println!(\"Hello world!\");\n}"
  },
  "annotations": {
    "audience": ["user", "assistant"],
    "priority": 0.7,
    "lastModified": "2025-05-03T14:30:00Z"
  }
}
```

Here `audience` lists both the user and the assistant, `priority` is 0.7 (1 is most important, 0 least), and `lastModified` is an ISO 8601 timestamp.